**Review: startup logic of a modern-only MCP client on stdio**

The client under review implements only modern Model Context Protocol (MCP) versions: revision `2026-07-28` and later, which carry version, identity and capabilities in per-request `_meta`. The proposed logic is:

1. Launch the server process.
2. Send the first real request straight away, with no call to `server/discover`.
3. On any error, show "connection failed".

**Step 2 is valid against modern servers.** A modern client works with a modern server, and `server/discover` is optional there. The same holds for a dual-era server, one that supports both modern and legacy versions. It serves the client statelessly according to the mutually supported version.

**Step 2 is risky against legacy servers.** A legacy server (`2025-11-25` or earlier) expects an `initialize` handshake, and this client cannot work with it. The failure can take three shapes. The server may return an implementation-defined error, it may stay silent, or it may process an era-ambiguous method under legacy semantics. On stdio, clients SHOULD send `server/discover` first so that the failure is deterministic. Please add that call, and then give the user an actionable error in place of the generic message.

**Step 3 discards a recoverable case.** Modern and dual-era servers both report a version mismatch as `UnsupportedProtocolVersionError`:

```json
{
  "jsonrpc": "2.0",
  "id": 1,
  "error": {
    "code": -32022,
    "message": "Unsupported protocol version",
    "data": {
      "supported": ["2026-07-28", "2025-11-25"],
      "requested": "1900-01-01"
    }
  }
}
```

The client SHOULD pick a version from `supported` that it also implements and retry. Here that is `2026-07-28`. An error for the user is the right outcome when no compatible version exists.